Workload Identity Federation (WIF) is a way for code to authenticate to the Claude API with short-lived tokens. It serves code that runs in CI, on a server, or in a cluster. WIF depends on an identity provider, meaning a service that hands the workload a signed token stating what the workload is. Many platforms refer to these as OIDC tokens. GitHub Actions, AWS, Google Cloud, and Kubernetes each issue tokens of this kind.